One bucket, named twice, keeps Safety Cases and Transcripts (readable prompt and response copies) from going missing, which can happen when an Admin API request creates a Claude Platform workspace for Enterprise Frontier Safeguards (EFS) with two different buckets. The two fields are `safeguards_storage` and `transcripts_storage`. Java and PHP spell them `safeguardsStorage` and `transcriptsStorage`, while C# and Go use `SafeguardsStorage` and `TranscriptsStorage`. A customer-managed key, if there is one, goes in `external_key_id`, written `externalKeyId` in Java, `externalKeyID` in PHP, and `ExternalKeyID` in C# and Go.